# Troubleshooting: Claude for iOS does not appear in the App Store

**Symptom:** A person looks for Claude for iOS, the Claude app for iOS and iPadOS devices, and cannot locate it in the App Store.

**First, confirm the search.** The phrase to search for in the App Store is "Claude by Anthropic". When the listing appears, selecting "Get" begins the download.

**If the app still cannot be found, consider three possible causes:**

| Possible cause | What to check |
|---|---|
| Unsupported region | The person may be located in a region where Claude is not supported. The Claude Help Center article at https://support.claude.com/en/articles/8461763-where-can-i-access-claude covers where Claude can be accessed. |
| Unsupported device | The device itself may not be supported. |
| Unsupported version of iOS | The operating system may be older than the minimum that the app supports. |

**Version requirements.** Claude for iOS supports iOS 18.0 and later. On an iPad, the supported versions are iPadOS 18.0 and later. A device running anything earlier than 18.0 is on an unsupported version, which may explain why the app is missing from the App Store.

**Narrowing it down.** The version number is a concrete thing to compare. If an iPhone runs iOS 18.0 or above, or an iPad runs iPadOS 18.0 or above, the version meets the requirement, and the region and the device are the two remaining possibilities to look at.